Centers of excellence, as described in Anthropic's Enterprise AI Transformation Guide for Retail, are specialized teams dedicated to sustaining and expanding AI capabilities. The guide gives them three functions. They develop best practices for implementation across functions, ensuring consistent approaches and knowledge sharing. They provide technical support and troubleshooting when users encounter challenges. They also experiment systematically with new use cases.